**Q: I study something fairly niche. My understanding is that Anthropic's bio-research plugin only rates basic science as impactful if it both teaches a lot and applies broadly. Is that so?**

That's mistaken. The Basic Science framework in the plugin's Optimization Function Selection skill has two axes: how much was learned, and how general or fundamental the object of study is. The skill says a high score on either axis yields substantial impact, and you don't need both.

It offers four key questions for assessing a basic science project:

- How many systems or organisms does this apply to?
- Does it update understanding of a fundamental process?
- Will textbooks need to be rewritten?
- What new questions does this open?